**We have to review an entire monorepo with Claude, and it won't fit in a single request. Do I just buy the biggest model and hope?**

If the work exceeds one context window, use the orchestrator strategy: split the job into parts and hand those parts to lower-cost Claude models. For a monorepo, that could mean one part per package. The orchestrator is one of two multimodel shapes that Anthropic measured on the Claude Platform. The other is the advisor, which suits a lower-cost model that stalls only on hard decisions. Both are narrower levers than prompt caching, which was usually the largest lever in Anthropic's measurements, so turn caching on first. Those measurements are internal and directional, so test the split on your own workload.